Wanting to be thorough, the author of a catering-quote writer drafts an offboarding call that sends every identifier on file at once, followed by a loop over each stored token.

The Claude Platform OAuth revocation endpoint (beta, subject to change) takes client authentication plus exactly one target. `connection_id` ends one connection, `user_profile_id` ends all of the app's connections on that user profile, and `token` ends the connection that an access or refresh token belongs to, with all of its tokens. For a departing caterer, one `POST` to `https://auth.claude.com/v1/oauth/revoke` is enough:

```json
{
  "client_id": "<client ID>",
  "client_assertion_type": "urn:ietf:params:oauth:client-assertion-type:jwt-bearer",
  "client_assertion": "<JWT>",
  "user_profile_id": "<uprof_ ID>"
}
```

`token_type_hint` is accepted and ignored. One exception applies to `token`: an access token from a connection approved with the deprecated `org:billing_attribution` scope ends only itself.